Running out of memory while processing whole-genome sequencing (WGS) data is one of the problems covered in the troubleshooting notes that Anthropic's Bio-Research plugin keeps for nf-core/sarek 3.7.1. The recommended remedy is to set the maximum memory to 128 GB. On the command line, that value is given as `'128.GB'` to the `--max_memory` option:

```bash
--max_memory '128.GB'
```